`ant apply` accepts agent files for Claude Managed Agents (beta), and such a file carries the `multiagent` block in its YAML frontmatter. The block is the same one that `agents.create()` takes. To enable dynamic workflows, which let the agent start runs that spread a large job across other agents, the frontmatter includes these lines (other agent settings are omitted here):

```yaml
multiagent:
  type: multiagent_20261001
  workflows:
    type: enabled
```

An agent with workflows enabled also needs a system prompt line that says when to start a run.